**Kubernetes, Helm values, self-hosted Claude Managed Agents: where do `mail` and `console.url` get nested?**

Put them under `config`, inside the `server` block that your values file already has:

```yaml
server:
  # your existing server values stay here
  config:
    mail:
      host: smtp.example.com
      from: cma-server@example.com
      recipients:
        - alerts@example.com
      username: mailer
    console:
      url: https://cma.example.com
```

Don't start a second `server` block for the email settings. When two blocks share a name, Helm keeps only the last one and shows no error, so the values in the first block would be dropped without any warning. If a `console` section is already there, add `url` to it rather than creating another.